**How to hand a refused conversation to a second model on the Claude API**

Use this procedure when you want your own application to decide what happens after the Claude API refuses a request. Sending a refused request to another model is called fallback.

1. **Detect the refusal in your code.** The application examines what came back and recognizes that the request was refused. In this pattern, that check is the developer's job.
2. **Send the request to a second model.** Once the refusal is identified, your code submits the refused request again, this time to a different model.
3. **Keep the conversation on the second model.** The switch covers more than the one retried request. Later turns of the same conversation also go to the model that took over, so record the current model with the conversation's state and read it before each new turn.

Consider a writing assistant whose user is on turn six when a request is refused. The application retries turn six on the second model, and turns seven, eight and onward are sent there as well.

**If the requests were sent as a batch**, the same idea works in bulk. Go through the batch's results, pick out the requests that were refused, and send them to another model in a second batch.

**To see these steps in use**, look at Claude Platform's refusals and fallback examples, which show refusal handling and fallback with a sample and its result. "Retrying a refused request on another model" matches the numbered steps above, and "Retrying refused batch requests" matches the batch variant. The set also includes examples on streaming with server-side fallback and on recovering from a rejected fallback credit retry.